A graduate student who already pays for Claude Pro wanted to try handing off coding jobs that keep running while his laptop is closed. His lab mate, an existing Max subscriber, mentioned a launch offer, and he asked how much it was worth and whether it was part of his normal allowance.

The offer came with the general availability of Claude Code cloud sessions, which run on Anthropic-managed cloud infrastructure. Anthropic offered existing Pro and Max subscribers a one-time credit for cloud sessions: $100 on Pro and $250 on Max. The credit was separate from usage limits, and terms applied. Under that offer, the student's amount was $100 and his lab mate's was $250. It had to be claimed, at claude.ai/code/claim-credit or with `/claim-credit` in the CLI, by October 7, 2026.